**Can I show Claude sample arguments for my tool?**

New to tool use with the Claude API here. I'm writing Go and I have an order lookup tool that takes IDs like `A-1001`. Right now I'm pasting samples into the description text. Is there a proper place for example inputs?

**Answer:** Yes, `anthropic.ToolParam` in the Anthropic Go SDK has an `InputExamples` field for this. Its type is `[]map[string]any`: each map is one example input, keyed by the tool's parameter names. For a tool whose schema has an `order_id` string, it looks like this:

```go
InputExamples: []map[string]any{{"order_id": "A-1001"}},
```

Since it's a slice, you can add further maps for more examples. `InputExamples` sits on the standard tool struct, and using it takes neither a beta header nor the beta client namespace.